`providers/cais/ask-caisey.md` is a file in Claude for Financial Advisors, a plugin from Anthropic published in the GitHub repository anthropics/claude-for-financial-advisors. The file sets the rules for a read of CAIS. In such a read, Claude puts questions to CAISey, which is CAIS's assistant, through the `ask_caisey` tool. The questions concern either a client's alternative investments or a fund.